"Can it fix a subtitle file and then check its own fix?" asks the founder of a video captioning startup. She pictures Claude opening a timing file, shifting some lines, and running a command to confirm that nothing overlaps, and she expects to wire each step by hand.

One tool on the Claude API already provides these abilities. Adding the code execution tool to a request gives Claude two capabilities in a sandboxed container. Bash commands let it run shell commands for system operations. File operations let it create, view and edit files directly, which includes writing code.

```python
tools=[{"type": "code_execution_20250825", "name": "code_execution"}]
```

With that Python `tools` value in `client.messages.create`, a supported model such as `claude-opus-5-6` first evaluates whether running code would help. It can then mix the two capabilities in any combination within a single request: view the file, edit it, and check it with a shell command.